**I already use Claude chat daily for my lab work. What would working "agentically" add that chatting doesn't?**

AI Fluency for Scientists, a beta course on Claude Academy, puts the difference this way: in a chat you direct every step, so the AI saves you time only while you are there. Working agentically means handing over a whole workflow instead. The course section "Learn to work agentically" teaches how to make that handoff and how to know whether you can trust the result. You finish it with a tested skill that does part of your work the way you would, and an agent that reports on your field every week.